**Qodo Skills and Shift-Left Code Review**

Qodo Skills is a plugin listed in the claude.com marketplace. Its listing describes it as "AI agents that integrate code quality, testing, security, and compliance checks into your SDLC," where SDLC stands for software development lifecycle.

The central idea of the plugin is shift-left code review, a term for moving review toward the earlier stages of development. According to the listing, Qodo Skills brings this capability into a developer's workflow by connecting Claude Code to the Qodo platform. The connection serves two purposes. Before committing, a developer can fetch the coding rules specific to a repository and enforce them. The developer can also resolve the issues raised in a Qodo pull request (PR) review directly from the terminal.

The rules have two kinds of structure: severity and scope. Severity states how binding a rule is, and there are three levels:

- **ERROR** marks a mandatory rule.
- **WARNING** marks a recommended rule.
- **RECOMMENDATION** marks an optional rule.

Two of these labels are easy to confuse. The level whose rules are recommended is called WARNING, while the level called RECOMMENDATION holds the optional ones.

Scope concerns where a rule applies. Qodo Skills rules are scoped in a hierarchy of three levels: organization, repository and path. Severity and scope answer different questions about the same rule, one about whether it must be followed and the other about which code it covers.